Kenji builds an assistant for a bicycle retailer. A specialist subagent, now called as a tool, reports that an order has shipped, and he asks whether the main agent should simply repeat that to the shopper.

According to step 4 of the skill in Anthropic's single-agent-loop-kit repository, the main agent should check the conclusion against data it can read cheaply before it repeats the conclusion to the user.

Kenji's main agent has no data tools, though, so it has only the evidence inside the subagent's result to go on. The skill says to leave it that way, because giving the main agent a data tool is a second change. He lists the missing check under what was skipped, which the step's check-in reports to the person who decides whether to keep the change.